WRONG_MEETING_PASSWORD, code `3004`, is the Zoom Meeting SDK for Web error for an incorrect meeting password. The error-code reference in the Zoom plugin for Claude says to verify the password parameter, whose name depends on the view: Client View uses `passWord` with a capital W, while Component View uses `password`. A Client View handler for the error looks like this:

```javascript
ZoomMtg.join({
  // ... options
  error: (err) => {
    switch (err.errorCode) {
      case 3004:
        alert('Incorrect meeting password');
        break;
    }
  }
});
```